Some applications call the Claude API without recording how many tokens each request used. A cost review of such an application does two things. It carries on with an estimate drawn from the request-building code, and it records the missing instrumentation as a change to make. That change belongs with the free wins, the category of cost work that leaves output quality untouched, and it consists of logging `response.usage` on each request.